Drafting announcements, converting feedback into roadmap items and recapping how launches land are three tasks that one entry in the Claude plugin marketplace says an AI assistant can help with, in the user's own voice. That entry is the LaunchNotes plugin. Its listing words the offer as "draft your announcements, turn feedback into roadmap items, and recap how your launches land, in your own voice."